**Some of our uploads to the Claude API are paths on disk, some are open binary handles, some are plain bytes. Do I need to convert everything to one form in Python?**

No conversion is needed. In the Anthropic Python SDK, `client.files.upload(file=...)` accepts a `PathLike` object such as `pathlib.Path`, a `BinaryIO` file-like object, or a `(filename, content, content_type)` tuple, which suits raw bytes:

```python
from pathlib import Path
from anthropic import Anthropic

client = Anthropic()
client.files.upload(file=Path("/path/to/file"))
client.files.upload(file=("file.txt", b"my bytes", "text/plain"))
```

The async client, `AsyncAnthropic`, has the exact same interface, and when it receives a `PathLike` it automatically reads the file contents asynchronously.